**Worked example: a returning user reviews a Life Sciences Marketplace setup**

Suppose a researcher once installed an MCP connector plugin from the Life Sciences Marketplace for Claude Code, whose GitHub repository is anthropics/life-sciences, and also used the `single-cell-rna-qc` skill. She now wants to know where each piece stands and what she can install on a new machine.

She begins with the connector. The repository was refocused on skills, which are domain-specific workflows, and MCP connector plugins are no longer part of it. Her installed connector will therefore get no more updates from this marketplace. If she needs to look at an earlier version, the git history still has it.

Next she checks the skill. `single-cell-rna-qc` is one of four skills that were removed, alongside `instrument-data-to-allotrope`, `nextflow-development` and `scvi-tools`. None of the four appears among the marketplace's available skills.

Finally she sets up Claude Code on the new machine. The marketplace is added first, and skills are installed afterward by plugin ID, which has the form of the skill's name plus `@life-sciences`. She picks two of the skills shown in the README's Quick Start:

```bash
# Add the marketplace
/plugin marketplace add anthropics/life-sciences

# Install skills
/plugin install scientific-problem-selection@life-sciences
/plugin install binder-gauntlet@life-sciences
```

The Quick Start shows a third install line, `/plugin install clinical-trial-protocol@life-sciences`, which she can run in the same way.